A single person can move all of an organization's design systems over from the Artifacts page. That migration is required before Claude Slides, which builds decks in conversations with Claude, can use those brand fonts and colors. The step applies to any design system that is kept in standalone Claude Design (claude.ai/design).